**What the Retool plugin for Claude does**

The Retool plugin connects Claude directly to a user's Retool workspace, according to its listing in the Claude marketplace. The listing names three kinds of work that the connection supports: managing users, configuring resources and running admin operations. It also says where the work happens, which is "directly from Claude Chat or Code."